A technical writer is drafting an onboarding guide for her team and keeps asking Claude Code to polish paragraphs that mention the word `ultracode`. Each time she types it, a multi-agent job starts when she only wanted an edit. She has begun misspelling the word on purpose.

In Claude Code, typing `ultracode` in a prompt triggers a dynamic workflow, which is a workflow that Claude writes and that uses agents. The Boolean setting `workflowKeywordTriggerEnabled` controls this behavior and defaults to `true`. Setting it to `false` lets her type the word without triggering a workflow:

```json
{
  "workflowKeywordTriggerEnabled": false
}
```

The key can go in any settings file: user (`~/.claude/settings.json`), project (`.claude/settings.json`), local (`.claude/settings.local.json`) or managed settings. It also appears in `/config` as **Ultracode keyword trigger**.